**`OTEL_EXPORTER_OTLP_ENDPOINT` in Claude apps gateway managed settings**

`OTEL_EXPORTER_OTLP_ENDPOINT`, when the Claude apps gateway's managed settings use it to name a collector, determines where gateway sessions send OpenTelemetry data. Claude Code 2.1.265 (September 8, 2026) changed those sessions to export directly to the named collector, bypassing the gateway's relay. Sessions with no named collector still use the relay. The release also added `user.email` and `user.groups` to the telemetry that Claude Desktop and Cowork send through a Claude apps gateway, matching terminal sessions.